**`client.beta.vaults.credentials.create` with `static_bearer` (Claude Managed Agents, Python SDK)**

`client.beta.vaults.credentials.create` attaches a credential to a Managed Agents vault, the per-user credential container. It takes the `vault_id`, a `display_name`, and an `auth` dict. With `"type": "static_bearer"`, the dict also carries the `mcp_server_url` and the `token`. For the GitHub Copilot MCP (Model Context Protocol) server, a static bearer token, meaning your GitHub personal access token (PAT), is the simplest form. Here `vault` was created earlier and `GH_TOKEN` holds the PAT.

```python
credential = client.beta.vaults.credentials.create(
    vault_id=vault.id,
    display_name="GitHub Copilot",
    auth={
        "type": "static_bearer",
        "mcp_server_url": "https://api.githubcopilot.com/mcp/",
        "token": GH_TOKEN,
    },
)
```